**Q: Checking my understanding of Zoom RTMS auth: the signaling and media handshakes get signed the same way?**

Correct. In the Zoom plugin's manual RTMS WebSocket example (anthropics/knowledge-work-plugins), one function produces the signature for both the signaling (control) handshake and the media (data) handshake. It joins the client ID, an ID value and the stream ID with commas, computes an HMAC-SHA256 keyed with the client secret, and returns the digest in hex.

```javascript
function generateSignature(clientId, idValue, streamId, clientSecret) {
  const message = `${clientId},${idValue},${streamId}`;
  return crypto.createHmac('sha256', clientSecret)
    .update(message)
    .digest('hex');
}
```

What changes by product is the ID value. Meetings and webinars use `meeting_uuid`, while Video SDK uses `session_id`.